A newly hired product counsel at a software company has installed an add-on for AI governance work and wants to know what it will do and how long setup will take. She runs the cold-start interview of the ai-governance-legal plugin, from Anthropic's claude-for-legal GitHub repository:

```
/ai-governance-legal:cold-start-interview
```

The interview's scripted opening names four kinds of help: AI impact assessments, vendor AI reviews, use case triage, and "keeping an eye on when the regulations move under you." It then says that before doing any of that, it needs to know "what kind of AI governance shop this is," and it estimates ten to fifteen minutes. The interview comes first because governance postures vary enormously. A company that builds AI products has almost nothing in common with one that deploys off-the-shelf tools internally.